To let Claude connect to a remote MCP server without credentials and prompt people only when the server requests a sign-in, choose **Sign in when needed** as you add the custom connector. To have each person go through the server's OAuth flow first, before any use of the connector, choose the option named **OAuth** or **Sign in now**, depending on the form of the dialog. When the deferred option is missing from the list, it is still reachable: select **OAuth** and enable it from the three-dot menu under **Other options**.